Some input spaces are large, visual or structural, and they are hard to put into plain text. These are the cases singled out as the strongest fit when someone asks Claude for an explorer, a visual tool or an interactive playground on a topic. The skill intended for those requests is `playground`, part of the playground plugin in Anthropic's claude-plugins-official repository, and it builds one HTML file with controls, a preview and a prompt to copy.